A junior analyst at a small research shop covers a retailer that reported results last night, and her manager wants a written update on the quarter. Anthropic's GitHub repository anthropics/financial-services has a command for this job. The earnings command, in the equity-research vertical plugin at `plugins/vertical-plugins/equity-research/commands/earnings.md`, analyzes quarterly earnings and creates a professional equity research earnings update report. Its front matter shows the input it expects:

```
description: Analyze quarterly earnings and create an earnings update report
argument-hint: "[company name or ticker] [quarter, e.g. Q3 2024]"
```

She supplies the retailer's name or ticker, then the quarter. The repository's README says nothing in it constitutes investment advice and that outputs are drafts for review by a qualified professional, so the update still needs human sign-off.